**Q: When I fetch a plugin by ID, how can I tell what it's called and who made it?**

A successful (200) response from Get Plugin, `GET /v1/organizations/plugins/{plugin_id}` in the Claude Enterprise Plugins API, carries `"type": "plugin"` along with identifying fields. An excerpt of an example response:

```json
{
  "id": "plugin_01JyHfbRkZvD1gW7oTqXc3Ne",
  "type": "plugin",
  "name": "code-review-helper",
  "display_name": "Code Review Helper",
  "description": "Reviews pull requests against your team's conventions.",
  "manifest_version": "1.2.0",
  "marketplace_id": "marketplace_01HxQ3v9KpZ2mTn8RwLc4Ys7",
  "owner": {"type": "organization"},
  "created_by": {
    "email_address": "user@example.com",
    "type": "user_actor",
    "user_id": "user_01WxYzAbCdEfGhJkMnPqRsTu"
  },
  "created_at": "2026-03-14T09:26:53.589793Z",
  "updated_at": "2026-03-14T09:26:53.589793Z"
}
```

For naming, read `name` and `display_name`. For authorship, `created_by` gives an email address, a type and a user ID, while `owner` in this example has the type `organization`. Timestamps are in `created_at` and `updated_at`.